**Marking an authorization request as Linked billing**

When your app wants a customer's Claude organization to pay for Claude API requests, its pushed authorization request to `auth.claude.com` has to identify itself as a Linked billing request. Two values in the JSON body do that in this Claude Platform OAuth beta. The value `organization_shared` goes in `connection_type`, and the value `platform` goes in `connection_auth_target`:

```json
"connection_type": "organization_shared",
"connection_auth_target": "platform"
```